An agent script often starts life on a workstation and later moves to a pipeline or server. With Claude Managed Agents (beta) on the Claude API, the suggested credential changes along with it. On the workstation, the recommendation is to sign in through the `ant` CLI, though an API key in `ANTHROPIC_API_KEY` is also an option. Once the code runs in CI, or on a server with an identity provider, the method to set up is Workload Identity Federation.